# Pre-shipment checklist for firmware under the `oss-review` skill

Embedded or firmware deployment means software shipped in hardware or as closed-system firmware. The `oss-review` skill in the ip-legal plugin of Anthropic's claude-for-legal repository singles out GPL as especially hard to comply with in this setting, and says to plan for it before shipping, not after.

**Sort the copyleft dependencies.**

- [ ] Mark GPL-2.0, GPL-3.0, AGPL-3.0, OSL and EUPL (depending on version) as strong copyleft. The skill associates these with broad source disclosure, which AGPL extends to network use.
- [ ] Mark LGPL-2.1, LGPL-3.0, MPL-2.0, EPL-1.0, EPL-2.0 and CDDL as weak copyleft. Their disclosure duty is file-level or library-level, and their linking rules vary.

**Plan for what GPL compliance involves in firmware.**

- [ ] Source disclosure is planned.
- [ ] A reproducible build is planned.
- [ ] Installation information, which is needed in some cases, has been considered.

**Confirm that each classified dependency has a full memo block.**

- [ ] The heading gives package@version and the license.
- [ ] The classification is one of Permissive, Weak copyleft, Strong copyleft, Public domain, Non-OSI or Unknown.
- [ ] Obligations for the embedded deployment are listed as a checklist.
- [ ] The risk rating is Critical, High, Medium or Low.
- [ ] The recommendation is one of five: comply with obligations, replace with an alternative, remove, attorney review before shipping, or seek a commercial license from the vendor.

The skill describes its output as a first-pass classification. Anything that classifies as strong copyleft or license-unknown goes to an attorney before the dependency ships.